### `policyHelper` in Claude Code

`policyHelper` is a Managed-scope Claude Code setting that names an executable, deployed by the administrator, which computes managed settings at startup. It lets an organization derive policy from device posture, identity, or a remote service where a static file wouldn't do. Claude Code runs the helper before it accepts the first prompt, and the settings the helper emits are treated as the managed settings for that session.